**`javascript_exec` returns its last expression**

`javascript_exec`, an optional member of the Claude API's browser use tool (`browser_toolset_20260801`), executes the script in its `text` input inside the page context. The result is whatever the last expression evaluates to, returned as text. For this input, the value of `a + b` is what comes back:

```json
{ "text": "const a = 2; const b = 3; a + b" }
```

The member is off by default and should be left disabled unless you need it.